Olivia leads product at an education company. She wants to hand an agent a target, a finished study guide for a biology unit, and have her dashboard match later evaluation activity to that specific target.

Managed Agents (beta) on the Claude API provides the `user.define_outcome` event, which defines an outcome that the agent should work toward. It goes in the `events` array of `POST /v1/sessions/{session_id}/events`. The agent begins work on receipt, so Olivia's app sends the event only when she is ready for the work to start.

The response echoes the event back in its `data` array, and the echo carries an `outcome_id` generated by the server. Subsequent `span.outcome_evaluation_*` events reference that id. Her dashboard saves the `outcome_id` from the echo and uses it to connect those evaluation events to the study guide outcome.